The degradation map of the Claude for Manufacturing plugin sets fallbacks for several missing settings. An RFQ (request for quote) goes stale after 5 business days in `customer-inquiry-intake` and `rfq-to-quote`, labelled "default, not plant-set". Without a report depth, `ncr-writeup` and `root-cause-capa` use full detail. Missing templates mean a neutral structure flagged as not the plant's controlled format. Missing vocabulary means canonical names, stated to be canonical and not the plant's. With no sites configured, every skill treats the plant as single-site and asks before applying any site-scoped value.